**Three spellings of `output_config.effort`**

`output_config.effort` is the Claude API parameter for effort, the main control over how much Claude Opus 5.6 thinks. Its name changes with the SDK language:

| SDK | Spelling |
| --- | --- |
| Java, PHP | `outputConfig.effort` |
| C#, Go | `OutputConfig.Effort` |

All of these refer to the same setting, whose default for Claude Opus 5.6 is `medium`.